Personal trainers at a gym franchise shrug when told that their workout-plan generator scores higher than last month. The generator runs on the Claude API, and its developer used `/claude-api hillclimb` to stop it from prescribing equipment that a member's branch doesn't have.

Before/after transcript pairs give the trainers something to read. A pair shows the same prompt under the baseline and under the winning version, side by side. The final report includes two or three, chosen from cases that illustrate the behavior the changes were targeting. For this generator, a good pick is a member at a branch without a rowing machine: the old plan on one side, the new plan on the other. The trainers can then see the quality change with their own eyes rather than taking the number on faith.